Holding the Admin role in the Claude Console is half of what it takes to enable the Compliance API on Claude Platform on AWS. Enabling it is what opens up the Activity Feed and the Safety Cases API (a beta API) to requests made with AWS credentials. The other half of the requirement is on the AWS side: the `UpdateComplianceSettings` IAM action.